**Must every Claude Tag API write carry the complete list of settings? My config file only tracks two of them.**

No, two is fine. The Claude Tag API (beta, Claude Enterprise organizations only) has six settings for Claude in Slack: `enabled`, `instructions`, `model`, `environment_id`, `guest_policy` and `reply_mode`. All of them are optional in a request, so you can send any subset:

```json
{"settings": {"enabled": true, "model": "opus"}}
```

Responses work differently and always hold all six settings, however few you sent. Your file may also not be the only writer: an organization owner can change the same six settings with no API call at **Organization settings > Claude Tag** in claude.ai (claude.ai/admin-settings/claude-tag).